**Q: Before I add a budget and a second custom tool to Anthropic's async tools sample for Claude Managed Agents, what does its Python event loop take for granted?**

It rests on three assumptions: the agent makes one `deploy` call, the session has no budget, and no other call waits on your client. Both of your changes fall outside them.

The loop handles only one tool name:

```python
case "agent.custom_tool_use" if event.name == "deploy":
    threading.Thread(target=deploy, args=(event.id, event.input)).start()
    send_message("While that runs, draft the release note.")
```

Here `deploy` runs the tool and sends its result, and `send_message` sends a `user.message`. A call to your second tool would match nothing, and a call stays open until it has a result. A repeated `deploy` call would request the note again. Budget amounts are in cents, so "500" is $5. Managed Agents is in beta.